A program started for a single claimed work item in self-hosted Claude Managed Agents (beta) needs a call that returns when the worker finishes with the session. The claim may come from your own poller or from `ant beta:worker poll --on-work`. The identifiers `work_id`, `session_id`, `environment_id` and `work_secret` (TypeScript: `workId`, `sessionId`, `environmentId`, `workSecret`; Go: `WorkID`, `SessionID`, `EnvironmentID`, `WorkSecret`) can be passed or left to matching `ANTHROPIC_*` variables. That call is `EnvironmentWorker.handle_item()` (TypeScript: `handleItem()`; Go: `HandleItem()`); for nonstop pickup of new sessions, use `run()` (Go: `Run()`).